After re-enabling Anthropic's Compliance API, an organization may see events in its Activity Feed from the time the API was off, although ordinary activity from that period went unrecorded and is unrecoverable. The explanation is that one category keeps being recorded during the off period and is only unreadable until the API is back on. Those are Access Transparency events, and this behavior holds if the organization is enrolled in Access Transparency.